**`sso_seat_tier_assignment_enabled` and `scim_welcome_email_enabled`**

`sso_seat_tier_assignment_enabled` is a Boolean in the Claude Compliance API's effective organization settings, returned by `GET /v1/compliance/organizations/{organization_id}/settings`. It reports whether members get their seat tier from their identity provider (IdP) groups, and admins see it as "Assign seat tiers to IdP groups". A second Boolean, `scim_welcome_email_enabled`, reports whether members receive a welcome email when directory sync (SCIM) adds them. Its admin label is "Send a welcome email to new members".